**Q: Do MCP maintainers get a pass on the AI rules? I've seen them use agents.**

They may use AI, but they get no pass on disclosure. The Model Context Protocol (MCP) AI Contribution Policy allows maintainers and trusted collaborators to use AI when contributing to MCP projects. The reasoning is that these people have been vetted on two counts: they understand the project deeply, and they have the domain expertise needed to steer AI agents in the right direction. The disclosure policy applies to them exactly as it does to other contributors, so a maintainer who uses AI assistance must declare it and state how extensively it was used.